**Our log pipeline captures everything the agent's tools print on our self-hosted Claude Managed Agents workers. Is there an Anthropic setting that expires or scrubs those logs?**

No Anthropic control reaches them. In a self-hosted environment, tools such as bash and file operations execute on infrastructure you run, and after tool output arrives there Anthropic cannot enforce retention on it. How long those logs are kept, and what gets redacted from them, are decisions you make and implement in your own pipeline. Tool inputs and outputs also flow to Anthropic's control plane so the model can see results, but that gives Anthropic no hold over the copies on your side. One value to keep out of logs entirely is the per-session work secret, `ANTHROPIC_WORK_SECRET`.